**Q: I'm new to async Rust. I want to pause between status checks on a Claude message batch. Does my project need any extra setup for that?**

Yes, one dependency setting. The pause between polls uses `tokio::time::sleep`, which requires tokio's `time` feature. Add it from the command line:

```
cargo add tokio --features time
```

With the feature enabled, your Claude API Rust SDK code can wait and then ask the Message Batches API for the batch's latest state:

```rust
tokio::time::sleep(std::time::Duration::from_secs(60)).await;
batch = batches.retrieve(&batch.id).await?;
```

Here `batches` is the handle returned by `client.messages().batches()`. Repeat those two lines while `batch.processing_status` is anything other than `MessageBatchProcessingStatus::Ended`.